Remove Plugin Installation Setting, a Plugins API endpoint in the Claude API for Claude Enterprise organizations, accepts an RBAC Group's ID (prefixed `rbac_group_`) as its `target` path parameter. Called that way, `DELETE /v1/organizations/plugins/{plugin_id}/installation_settings/{target}` removes the group's own installation setting for the Plugin. The members of that group then fall back to the Plugin's organization-wide setting or to the settings of the other groups they belong to.